**Q: Writing the ops runbook for an MCP tunnel that uses Workload Identity Federation. Which credential chores does the stack do, and which stay with my team?**

With programmatic access on an MCP tunnel (research preview on Claude Platform), the tunnel stack running in your network does four things itself:

1. Mints short-lived API tokens from your identity provider.
2. Fetches the tunnel token through the Tunnels API.
3. Generates the CA and the server certificate locally.
4. Registers the CA's public certificate with Anthropic, and only that certificate.

The private key never leaves your environment. Two duties remain with your team and belong in the runbook: securing the private keys, and renewing the server certificate before it expires.